Anthropic's position on Claude for legal work is that lawyers and legal teams can use Claude for research, drafting, contract review, and litigation prep without putting privilege or client confidentiality at risk, provided they have the right configuration and the right practices. Anthropic offers this as its own perspective on its products and the public record as of June 2026. It is not legal advice, and the right answer for a given practice depends on its jurisdiction, its clients, and its matters.